Model training is within the purposes for which Anthropic may process what people contribute to its studies, surveys, and interviews, such as Anthropic Interviewer. More broadly, those contributions can support research, product improvement and model improvement. The Supplemental Anthropic Interviewer Privacy Policy lists a purpose of improving the Services and conducting research that includes model training, and it calls the information involved Study Participation Data.